`listen_addr`, `tunnel_domain`, `tls` and `routes` are the four top-level keys that the MCP tunnels quickstart for Claude Platform (research preview) puts in its proxy config, `config/mcp-proxy.yaml`. An MCP tunnel connects Claude to a private MCP server. `listen_addr` is `":8080"`, and `tunnel_domain` holds the domain shown for the tunnel in the Claude Console. The `tls` block names `cert_file` and `key_file`, and `routes` is a map. In bash, a heredoc fills in the domain from the `TUNNEL_DOMAIN` variable:

```bash
cat > config/mcp-proxy.yaml <<EOF
listen_addr: ":8080"
tunnel_domain: ${TUNNEL_DOMAIN}
tls:
  cert_file: /data/tls.crt
  key_file: /data/tls.key
routes:
  echo: http://hello-mcp:9000
EOF
```